# Federation rules in the Claude API and how they are updated

Workload identity federation lets an external OIDC identity obtain access to Anthropic. The object that authorizes this is the `FederationRule`, a rule that binds the external identity to Anthropic. During a token exchange, the rule evaluates its match conditions and mints an OAuth access token for the target it resolves to. Each minted token is scoped to exactly one workspace in which the rule is enabled. If the rule is enabled in several workspaces, the caller picks one at exchange time.

An existing rule is edited with the Update Federation Rule endpoint:

```
POST /v1/organizations/federation_rules/{federation_rule_id}
```

The update is partial. The path parameter `federation_rule_id` identifies the rule being changed, and the response is the `FederationRule` object.

Two separate permission questions apply. The first concerns the caller's credential. It must be an OAuth access token carrying the `org:admin` scope, which comes either from running `ant auth login --scope org:admin` or from a workload identity federation rule. An Admin API key is not accepted here.

The second concerns the rule's own `oauth_scope`, the space-separated scopes granted on the tokens it mints. An OAuth caller can manage rules whose `oauth_scope` is `workspace:developer` or `workspace:inference` and can set the field to those values. Other scopes, `org:admin` among them, may need a Console session.

The reach of a rule can also change through an update. Sending `applies_to_all_workspaces: true` enables the rule in every workspace of the organization, including ones created afterward. Sending `false` fails with a 400 when it would leave no workspace enabled, although a rule that has only a legacy `workspace_id` binding continues to mint.